**Does Anthropic publish more than snippets for computer use?**

*The short loop examples make sense, but I assumed the container, tools and UI were all left for me to figure out from scratch.*

Anthropic maintains a complete working example, the computer use reference implementation, at https://github.com/anthropics/claude-quickstarts/tree/main/computer-use-demo. It has four parts:

- The `Dockerfile` defines a containerized environment suitable for computer use.
- The `computer_use_demo/tools` directory holds implementations of the computer use tools.
- The file `computer_use_demo/loop.py` is an agent loop, the program that calls the Claude API and runs the tools Claude requests.
- A web interface covers the container, the loop and the tools.

To run it with `computer_toolset_20260801`, pick a model that supports that toolset and then select the toolset under **Tool Versions** in the web interface's sidebar.